# Administrator FAQ: Claude Code models, surveys, and the advisor tool

**Can the `/model` picker show the models our gateway offers?**

Yes, when `ANTHROPIC_BASE_URL` points at an Anthropic-compatible gateway. Set `CLAUDE_CODE_ENABLE_GATEWAY_MODEL_DISCOVERY` to `1`, and Claude Code builds the picker from the gateway's `/v1/models` endpoint. Discovery is off until you enable it.

**Will developers see everything the gateway lists?**

Not if the session receives an `availableModels` allowlist, which keeps filtering the discovered models.

**How do we get that allowlist to sessions?**

Ship it through MDM (mobile device management) or a managed settings file. Organizations that use server-managed settings should put the list there as well, because those settings can take precedence. Check where the list applies before you do.

**We already set `DISABLE_TELEMETRY`. Can we still collect session quality ratings?**

Set `CLAUDE_CODE_ENABLE_FEEDBACK_SURVEY_FOR_OTEL=1`. The "How is Claude doing?" survey is then routed to your own OpenTelemetry (OTEL) collector. Ratings leave only as OTEL events to that collector, and Anthropic receives no survey data in this mode. The variable works when `CLAUDE_CODE_DISABLE_NONESSENTIAL_TRAFFIC`, `DISABLE_TELEMETRY`, or `DO_NOT_TRACK` is set and has no effect otherwise. `CLAUDE_CODE_DISABLE_FEEDBACK_SURVEY` and the organization product feedback policy both take precedence over it.

**The advisor tool is deprecated. Can we keep it after it turns off?**

On Claude Code v2.1.353 or later, `CLAUDE_CODE_ENABLE_DEPRECATED_ADVISOR=1` keeps it in use. Managed settings, user settings, and the shell are all valid places for the variable. A copy in project or local settings is ignored.

```json
{
  "env": {
    "CLAUDE_CODE_ENABLE_DEPRECATED_ADVISOR": "1"
  }
}
```